An exported `ANTHROPIC_AUTH_TOKEN` is sent by Anthropic's SDK and the `ant` CLI on every call from that shell, whichever profile is active, provided `ANTHROPIC_API_KEY` is unset. The admin token used for Claude Platform's Admin API is short-lived, and nothing renews it inside the variable. When requests return 401, export it again, which gets a new token if the old one expired:

```bash
export ANTHROPIC_AUTH_TOKEN=$(ant auth print-credentials \
  --profile admin --access-token)
```

If 401s continue, repeat the same `ant auth login` command used originally, then export once more.